Earlier in the session, Kwame asked Claude Code to follow his development server's log. The bug is now fixed, yet reports about log lines keep arriving while he works on something else. He also has a subagent, a helper Claude spawned with its own context window, that set up a few watches of its own.

These background watches come from the Monitor tool, and there are two ways to stop one: ask Claude to cancel it, or end the session. Kwame wants to keep his session, so he tells Claude to cancel the log watch.

The subagent's watches don't have to be cancelled one by one. Stopping a subagent that started monitors stops those monitors along with it. Kwame opens `/tasks` and stops the subagent there.